**`resumption.token` in a retry after a refusal**

`resumption.token` is the request field that carries the resumption token back to the Claude API under the Resumable Messages beta. After a refusal whose `stop_details.resumption.type` is `available_on_other_model`, copy the token from the refused response into this field and resend the request. The retry has three more requirements:

- It goes out within 5 minutes.
- Its `model` is one that a fallback credit retry allows.
- It omits `fallbacks`.